`endpoint_url` and `workspaces` are the two fields in a minimal body for creating a telemetry destination (an OpenTelemetry export target) with the Claude API's `POST /v1/organizations/telemetry_destinations`. `endpoint_url` is the base URL of your collector's OTLP/HTTP endpoint; it must use `https` and a hostname, and it leaves off `/v1/traces`, which the API appends on delivery. `workspaces` selects what the destination covers, and `{"type": "all"}` means every workspace of the organization. Fields such as `display_name` and `headers` are optional.

```json
{
  "endpoint_url": "https://gateway.example.com",
  "workspaces": {
    "type": "all"
  }
}
```